What a user types into Claude Desktop and what Claude answers are not part of the data sent for usage analytics. The same is true of host names, connector names, folder and project names, the names of tools with their inputs and outputs, and the names and contents of files. In a third-party (Desktop 3P) deployment, none of these ever appears in a Claude Desktop usage report.